Proxy support in Claude Desktop lets an agency using Claude for Government route the app's traffic through its network's proxy server. One case calls for testing ahead of time. If the proxy inspects TLS, administrators should use a pilot device to validate three things before rollout: sign-in, sending a message, and a shell command that Claude runs.